Augment Code, often shortened to Augment, is a small software company based in North America. It builds AI-powered software development tools for teams that work with enterprise systems such as networking platforms, databases and storage infrastructure. Anthropic's customer case study on the company says that Augment uses Claude on Google Cloud to give enterprises an AI expert that understands their software systems and helps teams navigate their code.